**Locating your MCP App's markup while debugging in Claude Desktop**

Someone who has Developer Tools open in Claude Desktop and wants to examine their own MCP App (an app rendered with a Model Context Protocol tool call) should begin at the tool call element in the conversation. Inspecting that element reveals two levels of iframes, an outer one and another nested within it. Stopping at the outer frame is one level too early, since the app's content is loaded into the inner iframe.